**`cmek_key_disabled` and `storage_bucket_unreadable` on a 400 message read**

`cmek_key_disabled` means your customer-managed key refused a Safety Cases API message read (a request to read a flagged message). `storage_bucket_unreadable` means your bucket refused it. Either code arrives with a 400 error, in `error.details.error_code`. Fix whichever cause the code names, then send the read again. If the error continues after that, contact your Anthropic account team.